Twenty is the maximum number of predefined agents that can be offered to a workflow run's plan when a Claude Managed Agents agent is defined with Anthropic's Terraform provider (public beta). A configuration that offers none can leave the default of null or supply an empty list, with the same meaning either way. On the `anthropic_beta_agent` resource, these agents are listed in `predefined_agents` under `multiagent.multiagent_20261001.workflows.enabled`.

```terraform
multiagent = {
  multiagent_20261001 = {
    workflows = { enabled = { predefined_agents = [] } }
  }
}
```